**The `claude_code.api_request` event**

`claude_code.api_request` is the OpenTelemetry event that Claude Code logs for API responses, with `event.name` set to `"api_request"`. It includes `model` (the model used, for example "claude-sonnet-5"), `duration_ms` (request duration in milliseconds) and `request_id` (the API request ID, such as `"req_011..."`). `client_request_id` is a client-generated UUID sent as the `x-client-request-id` request header. Estimated cost appears twice: `cost_usd` in US dollars, and `cost_usd_micros` as an integer in millionths of a US dollar.